**`--add-dir` directories and plugin settings**

A directory passed to Claude Code with `--add-dir` can contribute the `extraKnownMarketplaces` and `enabledPlugins` settings. Claude Code 2.1.319 (November 6, 2026) tied this to trust. The added directory contributes `extraKnownMarketplaces` only once its own trust dialog has been accepted, and in interactive sessions the same condition applies to `enabledPlugins`.

```bash
claude --add-dir ../shared-tools
```

Here, `../shared-tools` needs its own trust dialog accepted first.